The Model Context Protocol (MCP) Events extension (SEP-3415, created 2026-10-05) relies on transport backpressure and server-controlled frequency in place of protocol-level flow control. TCP flow control throttles the server when the client stops reading from the connection, and OS pipe buffers have the same effect on stdio. In push mode, the server controls how often it checks upstream sources and delivers events. In poll mode, `nextPollMs` lets the server throttle the client explicitly.